Logs can tell a developer how long a Claude API call lasted, yet they do not show every structural reason behind the duration. Whether the material sent on each call is cached, and what that material consists of, are examples of facts that determine latency but must be found elsewhere. The place to find them, without any API charge, is the application's own code: the part that builds requests and the agent loop.